**Namespaces in Claude Code slash command layouts**

A namespace, in a Claude Code command layout, comes from the subdirectory that holds a command file. It appears in `/help` while the command keeps the name of its file. The plugin-dev command-development skill shows the mapping:

```
.claude/commands/
├── ci/
│   ├── build.md        # /build (project:ci)
│   ├── test.md         # /test (project:ci)
│   └── lint.md         # /lint (project:ci)
├── git/
│   ├── commit.md       # /commit (project:git)
│   └── pr.md           # /pr (project:git)
```

Its stated benefits are logical grouping by category, a visible namespace in `/help`, and related commands that are easier to find.